Suppose a job uses 2 million uncached input tokens and produces half a million output tokens. At $2 per million for input and $10 per million for output, it costs $4 plus $5, or $9 in total. The Batch API halves both parts, which brings the same job to $4.50. Those rates belong to Claude Sonnet 5.5, where prompt caching is priced per million tokens at $2.50 for 5-minute writes, $4 for 1-hour writes, and $0.10 for reads (5% of this model's base input price).